Developers who need tuning advice specific to Claude's latest models, or who want every Claude prompting technique in one place, are pointed to a single starting page. It serves as the living reference on the subject and is located at https://platform.claude.com/docs/en/build-with-claude/prompt-engineering/claude-prompting-best-practices. Its title in the Claude documentation is "Prompting best practices."